The shortlist table in a report from `/claude-api cost-optimize`, the Claude API cost-optimization workflow, carries a required caption: "ranked by savings ceiling, not application order." The caption tells readers that row position reflects how much each lever could save at most. The sequence for applying the diffs appears separately, in the proposed changes, where free wins come first, then effort and budgets, then model choice.